**No token budget for thinking on Claude Sonnet 5.6: what to set instead**

A developer who tries to size the thinking of Claude Sonnet 5.6 with a token budget gets a 400 from the Messages API, and Claude Opus 5.6 and Claude Opus 5.5 respond the same way. These models always think, and their depth is chosen by level. They start at `medium`, whereas Claude Opus 5 starts at `high`. The level is set with `effort` inside `output_config`.

```json
"model": "claude-opus-5-6",
"output_config": {"effort": "high"}
```